**Q: Claude Cowork spend limits: how do they work, and what wins if someone's in several groups?**

Spend limits are group-based. When a user belongs to more than one group, an org-wide setting determines which group's limit applies to them. If an analyst sits in both a finance group and a pilot group with different limits, that single organization-wide setting resolves the conflict.

An org-level cap also takes precedence over individual seat limits. A generous limit on one person's seat therefore doesn't get around the cap set for the whole organization. These spend controls are among the things admins can govern directly in the product.